**"Treating the budget as a wall (or ignoring it)"**

"Treating the budget as a wall (or ignoring it)" covers two opposite errors in eval hill-climbing on a Claude-powered app when cost is a guardrail. Ignoring the budget means running past the agreed ceiling without permission; if the loop is going to exceed it, the user is asked first. Treating it as a wall means stopping cold at the limit while the test score is clearly still climbing, without offering the user the option to continue.